**No separate switch for a connector's in-chat app**

A user of claude.ai or the Claude desktop app who wants a service's app, such as a task tracker's project board, to appear in conversations does not need to enable the app separately. Connecting the service through the Connectors directory is the whole setup, because the app is included with the connector. This holds for the connectors that Claude calls interactive connectors.